Suppose you are on Opus 5.5 in Claude Code with fast mode on and select Opus 4.7. The higher speed stops, since most models without fast mode support switch it off. Returning to a supported Opus model restores fast mode automatically, as long as your saved preference for it is on. If you have configured per-session opt-in, under which fast mode resets with each session, nothing is restored by itself and you need to run `/fast`.